**From forgetful agent to one that recognizes returning users**

Customers dislike restating their size, budget and materials at every visit. An application can avoid this by keeping a mapping from each of its user IDs to the ID of a file store created for that person. Whenever the person returns, the new session names that store in `resources`, and Claude uses its file tools on the directory mounted under `/mnt/memory/` to read old notes and add new ones. The application views the same notes through the Memory API. These file stores are the memory stores of Claude Managed Agents, a public beta whose API may change before general availability.